The `agent` field of `POST /v1/sessions` in Claude Managed Agents (beta) tells a new session which persisted agent config to use. It accepts two forms. A plain string ID is shorthand that selects the agent's latest version. An object carrying `type`, `id` and `version` pins the session to the version it names.

```
agent: "agent_abc123"                  // latest version
agent: {type: "agent", id, version}    // explicit version
```